Two kinds of questions reach Aiko's internal tool for a city planning office. Some colleagues ask what a long report says overall, and others ask what it says about one particular street. She has a single index and suspects the two question types deserve separate handling.

The Claude Cookbook notebook "RouterQuery engine" (March 1, 2024) builds two LlamaIndex indices over the same loaded documents, in Python with Claude Opus 5.5 as the LLM. A `SummaryIndex` serves summarization questions, and a `VectorStoreIndex` serves questions about specific context:

```python
from llama_index.core import SummaryIndex, VectorStoreIndex

summary_index = SummaryIndex.from_documents(documents)
vector_index = VectorStoreIndex.from_documents(documents)
```

Both classes come from `llama_index.core`, and both take the same `documents`, which the notebook loads with `SimpleDirectoryReader`. Aiko's whole-report questions match the first index, and her single-street questions match the second.